**`ant` CLI 2.0.0 and the SDK majors released with it**

`ant` CLI 2.0.0 and the matching Anthropic SDK releases (Python 2.0.0, TypeScript 1.0.0, C# 13.0.0, Go 2.0.0, Java 3.0.0, PHP 1.0.0, Ruby 2.0.0) put `anthropic-version: 2026-10-21` on each request, where earlier versions sent `2023-06-01`. Their Amazon Bedrock and Google Cloud clients do the same. These releases also drop the removed parameters and old field names from SDK types and from CLI flags and output. On Amazon Bedrock, `2026-10-21` is available only for Claude 4.7 and later models, so SDK calls to models numbered 4.6 or lower stay on the SDK version they use today.